Tail insurance describes how the Claude orchestrator pattern, a frontier model planning and delegating to cheaper workers, paid off on routine search work in Anthropic's measurements. Average cost was about half, and cost at the expensive tail was lower still. The benefit did not generalize: on the harder full set the result reversed. A team considering the pattern for search should validate it on its own mix of task difficulty.